An IT helpdesk agent built on the Claude API counts the steps in which Claude shows the user nothing, and nudges it after several. The developer notices that every `thinking` block comes back empty, and the counter never resets on one. The requests set the thinking `display` field to `"omitted"`.

That setting is the cause. Under `"omitted"`, every `thinking` block is empty, so a count of silent steps that inspects those blocks is wrong. Anthropic's pattern for reminding a quiet agent uses `"updates"`, under which any `thinking` block with text is a progress update that can be shown to the user and counted as speaking.

With the Python SDK, the call to `client.beta.messages.create` should pass:

```python
thinking={"type": "adaptive", "display": "updates"},
```

The `betas` list must include `thinking-display-updates-2026-08-18`, since progress updates are a beta feature. Supported models include `claude-opus-5-6` and `claude-sonnet-5-5`.